A sales research assistant uses three kinds of tools: the developer's own CRM lookup, built-in tools and an MCP server's tools. Its home-made pending list only clears for the first kind. In Claude Managed Agents each kind has its own call event and result event, with a different ID field. The Python reference tool loop (`anthropic` 2.19.0+, Python 3.11+) matches them like this:

```python
match event.type:
    case "agent.custom_tool_use" | "agent.tool_use" | "agent.mcp_tool_use":
        calls[event.id] = event
    case "user.custom_tool_result":
        states[event.custom_tool_use_id] = "closed"
    case "agent.tool_result":
        states[event.tool_use_id] = "closed"
    case "agent.mcp_tool_result":
        states[event.mcp_tool_use_id] = "closed"
```

`calls` and `states` are dictionaries keyed by call ID. Custom results refer back through `custom_tool_use_id`, built-in results through `tool_use_id`, and MCP results through `mcp_tool_use_id`. Once marked closed, a call needs no further prompt or run from the client.